Zoom Rooms background image library endpoints get four distinct scope actions in the Zoom plugin's granular OAuth scopes reference. The `read` action covers getting or listing, `write` covers adding, `update` covers updating and `delete` covers deleting. This split applies both to library content and to library folders. For the content resource, the four scopes are:

```
zoom_rooms:read:background_library_content:admin
zoom_rooms:write:background_library_content:admin
zoom_rooms:update:background_library_content:admin
zoom_rooms:delete:background_library_content:admin
```